**We just cut off a customer ourselves. Is there somewhere on their Claude Platform user profile to note that it was our call?**

Yes: `external_user_details.account_status` records your own decision about the account. It is distinct from `enforcement_status`, which Anthropic sets and which you can't send. With the Anthropic Python SDK, where `profile_id` holds the stored `uprof_` ID:

```python
client = anthropic.Anthropic()

profile = client.user_profiles.update(
    profile_id,
    external_user_details={"account_status": "suspended"},
    metadata={"trial_cohort": ""},
)
```

The call marks the account as suspended. The `metadata` argument does a separate job in the same request: giving `trial_cohort` an empty string deletes that key, while other metadata keys stay untouched.